**Q: `GET /v1/organizations/ip_allowlist` gives me a 404. Did I get the URL wrong?**

That path is correct for the Claude API's Get IP Allowlist endpoint. Because the IP Allowlist API is in beta, it answers `404` in two specific situations. The first is a missing beta header. Every request must send this one, with no exceptions:

```
anthropic-beta: admin-ip-allowlist-2026-10-22
```

The second is an organization that has not been enabled for the beta. If the header is present and spelled exactly as above and you still see `404`, that is the cause to look into. Keep in mind as well that the API is offered to Claude Enterprise and Claude Console organizations and not to organizations managed through a cloud provider.